The break-even between the 5-minute and 1-hour prompt cache durations is the share of paused turns at which both settings cost the same, counting pauses that outlast the 5-minute cache. Anthropic measured it on a 20-issue triage job on the Messages API and found about 3%. By model, it was about 3.3% on Claude Sonnet 5, 3.1% to 3.2% on Claude Opus 5.5, and about 3.1% on Claude Sonnet 5.5. Each figure is the median of per-session break-even shares.